**Q: I own an organization in Claude for Government and have looked all over my admin portal for the SSO and SCIM settings. Shouldn't they be under my organization?**

They aren't there, because Claude for Government configures them at the tenant level. Single sign-on and the SCIM provisioning connection are managed on the tenant portal's **Identity and access** page rather than in the organization admin portal.

The routing rules that place people in your organization are managed on that same Identity and access page, by tenant administrators. If new people aren't ending up in your organization, take the routing rules to a tenant administrator. What the organization admin portal does offer, when it applies to your organization, is the Group mappings page, which maps directory groups to seat tiers and roles.